**Q: We've set up IP allowlists and zero data retention in our Claude Console organization. Once we link an app through linked billing, its requests inherit those settings, right?**

They don't. Under linked billing (in beta), the third-party app runs Claude in its own organization, and only the bill is routed to yours. Your organization's settings, such as IP allowlists, encryption keys, and data retention, including zero data retention, aren't applied to those requests.

The connection changes one thing: how this usage is billed. The terms and data arrangements that apply to your organization's use of Claude in the app are the same as they were before you linked.